**Q: I saved `xhigh` for my model in my user settings, and I thought a per-model value always beats a general one. So why would Claude Code follow my company's top-level effort setting?**

Per-model beats top-level only inside the same file. Across settings files, Claude Code resolves each model separately and uses the highest-precedence file that sets either of these:

- an `effortLevel` for that model under `modelSettings`, the key that saves effort per model
- a top-level `effortLevel` that applies to that model

An `effortLevel` in managed settings, the ones your organization deploys, therefore outranks a level you saved in user settings (`~/.claude/settings.json`). Settings files aren't the only thing that can displace your saved level, either: the `--effort` flag can also override it.